When a SOX control tester has no sequential listing of the items subject to a control, random selection becomes impractical. If those items are also relatively homogeneous, Anthropic's finance plugin offers a fallback that needs no technology and is simple to carry out, at the cost of statistical validity and with exposure to the tester's unconscious bias. The plugin's audit-support skill, found in the anthropics/knowledge-work-plugins repository on GitHub, calls this approach haphazard selection.